The engineering lead at a pet food subscription company approves only features that are out of preview. A developer proposes letting Claude script its reorder lookups, and the lead asks two things: how mature the feature is, and where it runs.

The proposal relies on programmatic tool calling, where Claude writes code that calls the company's tools inside a code execution container. Its status is stable, and it is stable on each of four platforms:

- Claude API
- Claude Platform on AWS
- Claude Models on Google Cloud (Anthropic managed)
- Microsoft Foundry (hosted on Anthropic)

The names are worth copying exactly, since the Google Cloud entry is the Anthropic managed offering and the Foundry entry is the one hosted on Anthropic. The feature also requires the code execution tool at `code_execution_20260120` or later and a supported model, for example `claude-opus-5-6`.